**Finding the agent ID and version on a deployment run**

To read the agent identifier and agent version attached to a Managed Agents deployment run, which is the record of one deployment execution, look for a nested object like this one:

```json
{"id": "agent_011CZkYqphY8vELVzwCUpqiQ", "type": "agent", "version": 1}
```

Here `id` gives the identifier, `version` is the number 1, and `type` reads `"agent"`. The Claude API's beta Get Deployment Run endpoint returns this object in the field named `agent`.